**Traceability file (MCP conformance, SEP-2484)**

The traceability file is a structured file, named `sep-NNNN.yaml`, that accompanies a Model Context Protocol (MCP) conformance scenario under SEP-2484 (created 2026-03-27). For the proposal being tested, it maps every MUST, MUST NOT, SHOULD and SHOULD NOT either to a check that exercises it or to a documented exclusion. In the example below, the first row names a check and the second gives an exclusion reason.

```yaml
sep: 1234
spec_url: https://modelcontextprotocol.io/specification/draft/section#anchor
requirements:
  - check: sep-1234-foo-present
    text: "MUST include `foo` in the response"
  - text: "MUST be rendered in a monospace font"
    excluded: "Client rendering; not observable at the protocol level"
```